**Finding out before an upgrade whether sandboxes will refuse to start**

A self-hosted Claude Managed Agents sandbox on Kubernetes won't start if it reaches an address its egress mode should block. In `closed` or `gateway` mode, you can detect this ahead of an upgrade. Choose a running sandbox pod where no session has yet run a command, and probe each address and port that your mode's startup checks cover with `nc`. This example tests the internet address `1.1.1.1` on port 443:

```bash
kubectl -n cma exec <pod-name> -c worker -- nc -z -w 3 1.1.1.1 443 && echo reachable
```

An exit code alone indicates a block, while `reachable` predicts a failed check. Errors concerning `nc` or the pod itself show that the test didn't run.